# Glossary: Availability Labels Beside Claude Model Prices

A listed price does not mean that every organization can call a Claude model everywhere. Two labels qualify some entries in Anthropic's Claude API pricing. Rates below are USD per MTok, meaning per million tokens.

**Limited access (limited availability).** Only organizations verified through one of Anthropic's verification programs can use such a model. The Cyber Verification Program is one example. An organization asks for access by applying to whichever program covers its use case. Three models carry the label, and each costs the same as the Claude Fable model that shares its version number:

| Limited model | Priced like | Base input / output |
| :-- | :-- | :-- |
| Claude Mythos 5.2 | Claude Fable 5.2 | $8 / $40 |
| Claude Mythos 5.1 | Claude Fable 5.1 | $10 / $50 |
| Claude Mythos 5 | Claude Fable 5 | $10 / $50 |

**Retired.** A retired model may still be offered on other cloud platforms, and the exceptions vary from model to model:

| Retired model | Still available on | Listed base input / output |
| :-- | :-- | :-- |
| Claude Opus 4.1 | Claude Models on Google Cloud (Google managed) and Bedrock | $15 / $75 |
| Claude Opus 4 | Claude Models on Google Cloud (Google managed) | $15 / $75 |
| Claude Sonnet 4.5 | Amazon Bedrock (bedrock-runtime) | $3 / $15 |
| Claude Sonnet 4 | Claude Models on Google Cloud (Google managed) | $3 / $15 |

Only Claude Opus 4.1 has exceptions on both clouds. Claude Models on Google Cloud (Google managed) and Amazon Bedrock are partner-operated platforms where the cloud provider sends the invoice, and their official prices appear on each provider's own pricing page.